**Planning for a breach on an MCP tunnel**

Someone writing a runbook for a Claude Platform MCP tunnel may need to know how to respond to a breach. The same person may also want advice on rotating the tunnel's credentials and on hardening the deployment. Anthropic gathers all three topics in a single guide, the one titled Security for MCP tunnels. The feature it applies to is in research preview on Claude Platform and is open only to those who have requested access.